Artifacts in Claude Desktop and claude.ai can pull in JavaScript libraries, for example React or a charting package, from six external hosts: `cdnjs.cloudflare.com`, `cdn.jsdelivr.net`, `cdn.tailwindcss.com`, `code.jquery.com`, `unpkg.com` and `cdn.plot.ly`. No other external host can supply a library to an artifact. An enterprise that wants library-dependent artifacts to work can therefore allowlist exactly these names.